**Hookify rule format? And which events can a rule match on?**

Each rule in the Hookify plugin for Claude is a markdown file, and its configuration goes in YAML frontmatter, the block of YAML settings at the top of the file. Rules support regex (regular expression) pattern matching, and that matching works across four event types:

- bash commands
- file edits
- user prompts
- session stops

So a Hookify rule can look for a pattern in a shell command, in a change to a file, or in a prompt the user submits, and it can also apply when a session stops. The rule then warns about or blocks the unwanted behavior.